**Q: A colleague told me our gateway's model IDs must start with `claude` or Claude Code ignores them. Ours look like `vertex_ai/claude-sonnet-4-6`. Do I need to rename everything?**

Not on current versions. Your colleague is describing the rule before v2.1.223, when gateway model discovery kept an entry only if its `id` began with `claude` or `anthropic`, which hid provider-prefixed IDs. From v2.1.223, Claude Code keeps any entry from the gateway's `/v1/models` response whose `id` has `claude` or `anthropic` somewhere in it, regardless of case. Both `vertex_ai/claude-sonnet-4-6` and `bedrock/anthropic.claude-sonnet-4-5` pass that filter for the `/model` picker. An ID with neither substring is still ignored. If developers can't see your prefixed IDs, check whether their version predates v2.1.223.